**Scope of the resolved-address check in srt**

The resolved-address check in Anthropic Sandbox Runtime (srt) vets the addresses that allowed hostnames resolve to, but only for what srt's proxy dials itself. It is not evaluated for connections routed through `parentProxy`, including one picked up from `HTTP_PROXY` / `HTTPS_PROXY` in srt's own environment, or through `mitmProxy`; that hop resolves the name and owns its address policy. On macOS, `allowLocalBinding` separately lets the sandboxed process connect to loopback ports without passing through the proxy.